Hooking the Zoom SDK's native session-join callback up to a handler object takes one `std::bind` assignment in the C++/CLI wrapper example of the Zoom plugin (Anthropic's knowledge-work-plugins repository):

```cpp
ZOOM_SDK::GetSessionService().m_cbonSessionJoin = 
    std::bind(&NativeEventHandler::onSessionJoin, &NativeEventHandler::GetInst());
```

Here `NativeEventHandler` is an unmanaged singleton class, and `GetInst()` supplies the instance on which `onSessionJoin` is called. The plugin's "SDK Wrappers and GUI Integration" guide places this statement inside the wrapper method `ZoomSDKManager::BindEvents()`.